When a table holds several records for the same key and only the latest should remain, number them newest first and keep number one. The numbering is `ROW_NUMBER() OVER (PARTITION BY entity_id ORDER BY updated_at DESC) as rn`, computed inside a common table expression called `ranked`. Filtering follows with `SELECT * FROM ranked WHERE rn = 1`, which leaves one row for each `entity_id`. Anthropic's knowledge-work-plugins GitHub repository lists this under "Deduplication" in the `sql-queries` skill of its data plugin.